The Zoom plugin is a partner-built Claude plugin kept in the GitHub repository anthropics/knowledge-work-plugins, and it is meant for planning, building, and debugging Zoom integrations. Its Meeting SDK skill contains a macOS file titled "macOS High-Level Scenarios", stored at `partner-built/zoom-plugin/skills/meeting-sdk/macos/scenarios/high-level-scenarios.md`. That file sketches three example app types. Scenario 1 is an enterprise desktop collaboration app, Scenario 2 is a media-rich custom meeting app, and Scenario 3 is a training operations console.